**Decision guide: will signing in again fix a Sentry authentication failure?**

A session in the Sentry autofix quickstart (`managed-agents/sentry-autofix`, on Claude Managed Agents) can fail with `mcp_authentication_failed_error` for two different reasons, and only one is cured by a new login.

**First, probe the vault credential.** Take the vault ID from `claude-lock.json` under `./agents/issue-fixer/vault.yaml`, run `ant beta:vaults:credentials list --vault-id <vault-id>` for the credential ID, then run `ant beta:vaults:credentials mcp-oauth-validate --vault-id <vault-id> --credential-id <credential-id>`. It returns `valid`, `invalid` or `unknown` along with the failing refresh or MCP step.

**If the token refresh has failed, sign in again.** Refresh breaks when the grant is revoked in Sentry, the Sentry session behind it lapses, or Sentry rejects the refresh token. Any registered webhook receives `vault_credential.refresh_failed`. Running `npm run sentry-login` archives the old credential, stores a new one, repeats the probe and prints `credential: validation status <status>`.

**If the organization rejects user-bound OAuth tokens, a new login doesn't help.** Organizations with enforced SSO or similar identity policies can reject such tokens on every API call, and the quickstart can't read their issues. Consent completes and the credential saves, so the trouble surfaces later as one of three signs: an `invalid` status from the `sentry-login` probe, `mcp_authentication_failed_error` on the session, or 403 from Sentry inside the MCP tool results.

**An organization-issued token can't be swapped into the MCP credential.** An org auth token or internal integration token isn't tied to a user's session, but `mcp.sentry.dev` accepts it only as `Authorization: Sentry-Bearer <token>`. Organizations don't configure that scheme, and the Anthropic vault can't send it. The Sentry triage quickstart shares the limitation. The Sentry plugin in Claude Code is unaffected, because Claude Code holds that OAuth session itself.